What `paused` certifies on a self-hosted Claude Managed Agents server is limited. The value appears in the agent's `status.type`, and it covers only what the server has recorded about that agent's own sessions. Some work can carry on regardless, so list the containers or pods that are still running. A sandbox can survive past `paused` in three cases. Its session may be terminated, archived or deleted. Its worker may have lost contact with the server. Or someone may have force-stopped its work item, an action that code inside the sandbox is able to take. You might have to stop such a sandbox yourself.